The lead of a small accounting-software team needs one internal helper in Claude Code that does a single job, and she wonders whether a very small design is appropriate. The plugin-structure skill, part of the plugin-dev plugin in anthropics/claude-plugins-official, describes a minimal pattern: a `plugin.json` manifest with only a `name` field plus one markdown command in `commands/`. Its example file recommends this pattern for four cases. They are quick prototypes, single-purpose utilities, learning plugin development, and internal team tools with one specific function. Her helper falls under the last case and also counts as a single-purpose utility. She can copy the layout of the sample hello-world plugin, which uses no scripts, hooks or external resources, and replace its greeting command with her own.